A program manager named Oluwaseun is building next year's roadmap and asks legal for "the date" of a new AI law so that he can put one milestone on his chart.

One date may not be enough, according to the reg-gap-analysis skill in the ai-governance-legal plugin of Anthropic's claude-for-legal repository. The skill notes that many AI laws phase in obligations over 2-4 years. It also notes that a regulation's enforcement date is often different from its effective date, and that specific provisions can have their own phase-in periods.

For that reason the skill tells Claude to note which obligations are live and which are upcoming, and to verify currency when answering the question of timing. The lawyer running the skill for Oluwaseun could then give him dates tied to particular provisions.